# Files and tool data in the Claude Agent SDK for TypeScript: a timeline from 0.3.329 to 0.3.335

A Claude Code session produces data that a host app may want: tool results, subagent output files and restored files. Four releases changed where that data is found and how long some of it is held.

**0.3.329: idle sessions held less.** This release made SDK sessions free large tool result data after 30 seconds of idleness, limited to data that no model request reads. Sessions keep the data while Remote Control is on.

**0.3.331: rewinding became safer, and more output files were named.** The `rewindFiles()` method had deleted files after a failed restore, and this release fixed the bug. The method also began refusing when managed settings contain `fileCheckpointingEnabled: false`. Separately, `task_notification.output_file` started naming the output file of a foreground subagent, matching what it did for background subagents.

**0.3.334: shell timing joined the notification.** The `task_notification` message gained `duration_ms` for shell commands, which reports how long the command ran.

**0.3.335: PDF page images had to be collected sooner.** For PDF pages returned by the Read tool, two places remain for getting the images: the `tool_result`, and a `PostToolUse` hook that the call waits for. Reading `file.outputDir` afterwards is not one of them. A host that used to gather page images from that directory at the end of a session should move the step into one of those two places.